A city transit agency shows each depot manager a "tagging compliance" score, computed as the share of Claude spend that carries a depot code. Managers complain that the score blames their staff for spend that nobody could have labelled.

They have a point. When a Usage and Cost Analytics API report (beta, header `analytics-usage-cost-2026-08-24`) groups by a chat and session tag, the rows where `tags.claude_apps` is `null` aren't limited to chats that someone left untagged. They also collect usage from apps where members can't set tags, and usage that occurred in a project but has no project recorded. Both kinds are expected in those rows, even when the tag is required. The developer should present the `null` amount as spend with no tag value, not as a count of missed tags.